**What has to change in my Messages API tool loop so Claude doesn't freeze during a long build?**

Two things turn on async tools, the feature that lets a conversation continue while a slow custom tool runs. First, declare the wait tool in the request's `tools`. A supported model such as Claude Opus 5.5 calls it when there is nothing else to do until a result arrives, and your application answers that call. Second, reply to the build's `tool_use` block right away with a `tool_result` block whose `status` is `"running"`. The call stays open until you send a final result, meaning any `tool_result` without that status. Your application runs the build and tracks the open call, because the API holds no connection during a wait. Only select models support this, and the list varies by platform.